**Smart reports for fixing friction and spreading good practice**

Smart reports, available on Claude Enterprise plans, support three kinds of follow-up. They name friction that appears across many sessions, where the fix is often a connector or setting an admin can turn on in minutes. They identify patterns a team keeps reinventing and provide a starting prompt for packaging them as a shared skill. They also surface sessions worth copying, such as one that produced a complete pipeline digest. The reports should not be used to evaluate individual performance or make employment decisions.